Document and podcast summarizers are classified on Claude Platform by whether end customers can direct Claude through the material being summarized. A summarizer is non-promptable if it summarizes whatever the end customer links to and nothing else. It is promptable if an end customer can put instructions in the file or episode and Claude follows them. Promptable and non-promptable are the two classes that the platform assigns to offerings, based on what end customers can do.